Over time a freelance photographer has connected several store accounts through Subtotal, and he has lost track of which ones are linked and which companies get his purchase records from each.

He can check this through Subtotal: For Shoppers, a plugin in the Claude marketplace that connects Claude to a shopper's purchase history from retail accounts such as Walmart, Target and Amazon. One of the things the plugin lets a user do is see their linked retail accounts and which brands receive purchases from each account.

The photographer signs in to Subtotal with his email and asks Claude to show his linked accounts and the brands receiving purchases from them. The view is per account, so he can tell which brands receive purchases from his Target account and which from his Amazon account.